`verifyZoomWebhookSignature(req)` checks incoming Zoom webhooks in the chatbot example of the Zoom plugin, a partner-built Claude plugin in anthropics/knowledge-work-plugins. It reads two headers, hashes a string built from the timestamp and body using HMAC-SHA256 with the webhook secret token, and compares the result with the signature. Missing headers or a mismatch throw an error.

```javascript
const signature = req.headers['x-zm-signature'];
const timestamp = req.headers['x-zm-request-timestamp'];

if (!signature || !timestamp) {
  throw new Error('Missing signature headers');
}

const message = `v0:${timestamp}:${JSON.stringify(req.body)}`;
const hash = crypto
  .createHmac('sha256', process.env.ZOOM_VERIFICATION_TOKEN)
  .update(message)
  .digest('hex');

if (signature !== `v0=${hash}`) {
  throw new Error('Invalid webhook signature');
}
```